Hoping to fit a second style manual into a newsroom copyediting bot, a developer reasons that the first manual is now reused from earlier requests and so no longer takes up room. The small `input_tokens` number in each response seems to confirm it.

That number is only one part. With prompt caching on the Claude API, the input count in a response's `usage` field is split across three fields, and all three count toward the context window. With illustrative figures:

```text
input_tokens                     900
cache_read_input_tokens      120,000
cache_creation_input_tokens    4,000
input in the context window  124,900
```

The cached manual still occupies its full share of the window. To decide whether the second manual fits, the developer should sum the three fields and leave room for the turn's output, which counts as well.